**Q: Spotted `strict` and `defer_loading` on a tool in someone's Claude API code. Are those real properties or their own additions?**

Both are real. A single tool definition on the Claude API accepts optional properties on top of its core fields, and they include `strict`, `defer_loading`, `cache_control` and `allowed_callers`. For a user-defined tool, the core is `name`, `description` and `input_schema`, with `input_examples` as another optional field. The four properties named here are part of a larger set, so treat them as examples of what a definition may carry.

One exception applies to client toolsets, the nameless entries used for computer use and browser use. There, `cache_control` and `allowed_callers` sit on the toolset entry, and `defer_loading` is set member by member.